**Briefing: the Arfiti Estonia plugin**

Arfiti Estonia is a plugin listed in the Claude plugin marketplace on claude.com, at https://claude.com/marketplace/plugins/arfiti-estonia. Its listing describes it as the "Estonia country pack for the Arfiti ERP". ERP stands for enterprise resource planning, and the pack is the Estonian set of features for Arfiti's ERP.

The first item in the listing is the monthly VAT (value-added tax) return. Two output forms are named for it. One is a KMD2 CSV, a comma-separated values file. The other is XML that is validated against an XSD, an XML Schema Definition that fixes the structure a document must follow, and this XML comes with the KMD INF annex. Alongside those files, the VAT portion of the pack includes a pre-close validation gate and the EC Sales List.

Payroll is the second item. The plugin handles it gross-to-net, meaning from gross pay down to net pay, and pairs it with the Estonian TSD declaration.

In short, someone who finds Arfiti Estonia in the marketplace should read its name as a country and a host system: Estonia is the jurisdiction, and the Arfiti ERP is the product that the pack is made for. KMD2, KMD INF and the EC Sales List belong to its VAT work, while TSD belongs to its payroll work.